Chats in the unified Claude experience, which combines chat and Cowork, are encrypted with a Claude Enterprise organization's customer-managed encryption key (CMEK) on the web, in Claude Desktop, and in the mobile apps. The key also covers each scheduled task's name, its instructions, and the content of its runs. OpenTelemetry export from Cowork sessions in the cloud is off under CMEK, including cloud runs of scheduled tasks and the part of a chat that runs in the cloud.